# Pre-launch inventory: files and variables behind gateway credentials in self-hosted Claude Managed Agents

Credentials never go in the settings file of a self-hosted Claude Managed Agents server. The file points to them by path or by variable name. Before you launch with `inference.provider: gateway`, work through the items that match your `inference.credentials.supplier`. All keys below start with `inference.credentials.`.

**Supplier `env` (one long-lived key)**

- [ ] `env.var` names the environment variable that holds the key. It is required.

**Supplier `azure` (Microsoft Entra ID tokens)**

- [ ] `azure.scope` is required. It is the application ID URI or application ID of the gateway's app registration, with `/.default` at the end.

**Supplier `oauth_exchange`, callback side.** The callback is the HTTP endpoint that returns a signed assertion.

- [ ] `assertion.auth.type` is required and is `mtls` or `bearer_file`.
- [ ] For `mtls`, `assertion.auth.cert_file` points to the client certificate and `assertion.auth.key_file` to its private key.
- [ ] For `bearer_file`, `assertion.auth.token_file` points to the file with the bearer token.
- [ ] Optionally, `assertion.auth.ca_file` names a PEM file of certificate authorities to trust for the callback.

**Supplier `oauth_exchange`, token endpoint side.** These items matter only if you exchange the assertion for a token.

- [ ] For a client secret, `exchange.auth.type` is `client_secret_basic` or `client_secret_post`, and `exchange.auth.secret_file` points to the secret.
- [ ] `exchange.client_id` is set whenever `exchange.auth` is used.
- [ ] Optionally, `exchange.ca_file` names a PEM file of authorities to trust for the token endpoint. This setting is separate from the callback's `ca_file`.
- [ ] `exchange.params` (at most 16 extra request parameters) and `exchange.headers` (every value quoted) are in the settings file, because neither has an environment variable.